**Checking `scopes_supported` before requesting refresh tokens in MCP**

A Model Context Protocol (MCP) client that desires refresh tokens has an optional extra scope available, provided the authorization server advertises it. The place to look is `scopes_supported` in the authorization server metadata. When the value is listed there, MCP authorization version 2026-07-28 (HTTP-based transports) permits, but does not require, adding it to the `scope` parameter of authorization and token requests. Issuing the refresh token stays at the authorization server's discretion. The scope in question is `offline_access`.